Why would a client need to accept two names for the same custom tool while self-hosted Claude Managed Agents is upgraded from 0.17.0 or earlier? Later releases stopped allowing one tool name prefix, and an agent whose custom tool uses it is unable to start sessions. You rename the tool in a new agent version and direct coordinators and clients there, and clients handle both names for as long as existing sessions last. The prefix that forces this work is `ant__`.